The `matcher` field, which sits on every entry in the `hooks/hooks.json` of the plugin-structure skill's advanced example (the `enterprise-devops` Claude Code plugin in Anthropic's plugin-dev plugin), appears in three forms. `"Write|Edit"` matches either of two tools, `"Bash"` matches a single tool, and `".*"` is a catch-all used on the `Stop` and `SessionStart` events.

```json
"matcher": "Write|Edit"
"matcher": "Bash"
"matcher": ".*"
```